The response body of Get effective organization settings (Anthropic's Compliance API) is an object with four top-level fields: `type`, set to `effective_organization_settings`, then `organization_id`, `settings`, and `api_keys`. The last two are lists. Each row of `settings` holds `name`, `type`, and `value`, as in this row:

```json
{
  "name": "content_redaction_enabled",
  "type": "boolean",
  "value": true
}
```

A row's `type` is one of `boolean`, `integer`, `string_list`, `provisioning_mode`, or `data_retention`, and it sets the shape of `value`.